**Q: I keep seeing the phrase "progressive disclosure" around Agent Skills. What does it mean, and is it something only certain agents do?**

Progressive disclosure is the loading strategy that every skills-compatible agent follows. Instead of putting everything about a skill into the model's context at once, the agent loads it in three tiers.

Tier 1 is the catalog: each skill's name and description, loaded at session start. Tier 2 is the instructions: the full body of the skill's `SKILL.md` file, loaded when the skill is activated. Tier 3 is the resources: scripts, references and assets, loaded when the instructions reference them.

If you are adding Agent Skills support to your own agent or development tool, this three-tier order of catalog, instructions and resources is the core principle to build around.